Each time Yuki's test run of her Zoom meeting listener breaks, she sits through five minutes of waiting and a string of retries before seeing the error. She is still building it and wants failures to show up quickly.

For this stage, the Zoom plugin's RTMS (Real-Time Media Streams) bot example offers a fail-fast profile for development and testing. The plugin is a partner-built one for Claude, and the profile looks like this:

```bash
export RTMS_CONNECTION_MAX_ATTEMPTS=2
export RTMS_CONNECTION_RETRY_DELAY_MS=2000      # 2s
export RTMS_RECONNECT_MAX_ATTEMPTS=1
export RTMS_RECONNECT_BASE_DELAY_MS=1000        # 1s
export RTMS_WEBHOOK_WAIT_TIMEOUT_MS=60000       # 1min
```

The wait for the `meeting.rtms_started` webhook shrinks from the default 5 minutes to 1 minute. The bot tries only twice to connect, 2s apart, and makes a single reconnection attempt after 1s if the stream drops mid-meeting.